Suppose Fatima, a backend developer at a veterinary software startup, finds that a note in a tutorial repository describes an API call differently from the official documentation. She needs to know which one to follow.

The repository is anthropics/launch-your-agent, which holds a Claude Code skill for building agents on Claude Managed Agents (CMA). Its README says that the CMA documentation is the authority for the API and gives the address:

https://platform.claude.com/docs/en/managed-agents/overview

Fatima should follow that documentation. The repository carries its own API material, including a reference of verified API call shapes and `cma-primitives.md`, an inventory of primitives and limits drawn from the public docs. It is also a reference implementation that is not maintained. Where its files and the CMA documentation differ on the API, the documentation decides.